**Labeling a Claude API Workspace with your own key-value pairs**

Custom labels such as a project name or an environment can be attached to a Workspace when it is created. Each label is a pair of strings, a key and a value, and keys starting with `anthropic` are not permitted. The pairs go in the optional `tags` map of the beta Create Workspace request, `POST /v1/organizations/workspaces`.

```json
{
  "name": "Mobile app",
  "tags": {"project": "mobile", "owner": "platform"}
}
```